**Who is the audience for strings like `high_risk` and `indeterminate` in Claude Managed Agents? Should I treat them as messages or as codes?**

Treat them as codes. They are `reason_code` values, which the server attaches to `ask` and `deny` outcomes when a tool call is evaluated under the `auto` permission policy. They have two intended uses. Your client can branch on them, for instance to handle a `high_risk` denial differently from an `indeterminate` one, and you can keep them in audit records of how each call was evaluated. They are not text to show to end users. If your product needs to tell someone that an action was blocked or is waiting for approval, write that wording yourself and keep the raw `reason_code` in your logic and logs.